**Field by field: what does a customer-managed key cover on an organization webhook endpoint?**

It covers three values: `name`, `description`, and the signing secret, which your receiver uses to verify delivery signatures. Other fields, `url` among them, aren't encrypted with your key.

This applies to the organization webhooks beta on the Claude API when your default workspace, where Anthropic stores the endpoints, uses a customer-managed encryption key. Timing matters too. On an endpoint created before the key took effect, each of the three values stays under Anthropic's key until a request encrypts it: any update for `name` and `description`, and a secret replacement for the signing secret.